**Scratchpad scripts: useful during the task, removable after**

Scratchpad files are temporary files, often Python scripts, that current Claude models (Claude 4.6 and later, Claude Haiku 4.5) sometimes create to test and iterate before saving their final output. They can improve outcomes, particularly in agentic coding. To keep them from lingering, ask for removal when the work ends:

```text
If you create any temporary new files, scripts, or helper files for iteration, clean up
these files by removing them at the end of the task.
```